Mei-Ling is designing a settings screen where each connected server gets a summary card showing its name, its version, and whether it offers tools, prompts, or resources. Her prototype fills the card by firing `tools/list`, `prompts/list`, and `resources/list` one after another to see which of them work.

The Model Context Protocol (MCP) specification version 2026-07-28 gives her a shorter route. One `server/discover` request returns the server's identity, its capabilities, and the protocol versions it supports, so the three probes are unnecessary for showing what kinds of features a server has.

Her card takes the feature badges from `capabilities`, the protocol versions from `supportedVersions`, and the name and version from `_meta['io.modelcontextprotocol/serverInfo']`. A client can use a server without ever calling `server/discover`; here it is simply the convenient way to gather the display information at once.